**I left `Does stuff with files` as a placeholder description in my Excel-related Agent Skill. Harmless, since Claude will read the full instructions anyway?**

It isn't harmless. Claude uses the `description` to decide whether to select a Skill, and it reads `SKILL.md` only once the Skill becomes relevant. `Does stuff with files` is too vague for that decision, and `Processes data` has the same flaw. Name the concrete actions and the terms that should trigger the Skill, as in Anthropic's Excel Analysis example:

```yaml
description: Analyze Excel spreadsheets, create pivot tables, generate charts. Use when analyzing Excel files, spreadsheets, tabular data, or .xlsx files.
```

The actions here are analysis, pivot tables and charts. The trigger terms are Excel files, spreadsheets, tabular data and .xlsx files.